Hiro, a high-school science teacher, has just handed back a stack of graded lab reports and wants the item crossed off without opening his list.

He can say "done with the lab reports" or "finished the lab reports". The task-management skill in Anthropic's productivity plugin (anthropics/knowledge-work-plugins) tells Claude what to do when a user says "done with X" or "finished X". There are five steps in `TASKS.md`, the shared task file: find the task, change `[ ]` to `[x]`, add strikethrough with `~~task~~`, add the completion date, and move the task to the Done section.

The result follows the skill's completed-task format, with the actual completion date in the parentheses:

```markdown
- [x] ~~Task~~ (date)
```

Hiro's task is moved rather than deleted, so it sits under Done with the day it was finished.